Writing a grading checklist for a car-repair chain's agent is going nowhere. The agent reassigns and closes work tickets in an outside tracker as service advisers ask, and there is no final file or report to grade.

That difficulty shows which kickoff fits. A Claude Managed Agents session starts with exactly one of two events. `user.define_outcome` with a rubric is the default for a single deliverable. `user.message` is the choice in three cases:

- The session is conversational.
- The agent answers a stream of questions or requests.
- The run changes records in outside systems, such as tickets, and produces no artifact.

The repair chain's agent matches the second and third cases, so its sessions begin with `user.message`. No outcome is defined per answer, and the two kickoff events are never combined.